**Idle events are the only report of a refusal**

Idle events alone report a refusal in Claude Managed Agents (beta) with async tools. Nothing reports it while a script works, and no event does if the agent reads a message first. The report is in `stop_details` (`stopDetails` in Java and PHP, `StopDetails` in C# and Go). An `end_turn` idle event includes it only if the refusal gave a category or an explanation. A `requires_action` idle event includes it even without either. Later idle events can repeat it until the next model request, so don't count each one as a new refusal.